A contractor building a Claude connector for an architecture studio assumes that when Claude calls the save tool again, the drawing must already be stored and the call can be trusted.

Neither is guaranteed. Under the experimental MCP extension `io.modelcontextprotocol/files`, the second call of an upload repeats the first call's arguments and adds `requestState`, the string the server issued, to `params`. The call doesn't prove that the bytes arrived. The server starts with two checks, in order:

1. It verifies that it issued `requestState`, and that the value hasn't expired or been used.
2. It compares the tool name, the arguments and the user with what `requestState` holds. Arguments are compared as JSON values, so member order and number spelling don't matter.

A failure in either check returns JSON-RPC error `-32602`. File checks come next. The extension may have breaking changes.